A call-center summarizer renews credentials for hundreds of client companies at the top of each hour. Some renewals come back as `429` and a few as `503`.

Under Linked billing in Claude Platform OAuth (beta), a token refresh at `auth.claude.com` that gets `429` revoked nothing. The same holds for a `503` refusal, which carries two marks: a `retry-after` header and `"type": "error"` at the top level of the body. In both cases the customer's refresh token can be sent again after a wait.

Wait at least as long as `retry-after` says, then resend. When a `429` has no `retry-after` header, back off before sending again.

Check both marks before treating a `503` this way. One that lacks either mark counts as any other `5xx`: the refresh might have worked, so it calls for a single immediate resend instead of a wait.